**Q: We pinned the `anthropic` Python package at a 0.x release ages ago. Can I bump it to v1 and expect everything to keep working?**

Don't count on it. Moving the Anthropic Python SDK from a 0.x release to v1 involves breaking changes, meaning existing code may need edits. They are listed in the v1 migration guide in the `anthropics/anthropic-sdk-python` GitHub repository:

https://github.com/anthropics/anthropic-sdk-python/blob/main/MIGRATION.md

Go through that list against your code before you change the pin. Check your interpreter too, because the SDK requires Python 3.10 or later.